Whether the route to a solution is already known decides which model Nate Schmidt of Cursor reaches for. When an engineer has a good sense of the path from A to B, a cheaper, less intelligent model may be enough. For someone standing at A with no idea where B is, Schmidt's rule, reported by Anthropic in July 2026, names Claude Fable 5 as "an excellent choice."